**Which tool results to distrust, and where to put them**

No tool output on the Claude API earns automatic trust, since any of it can carry text from outside sources. With async tools, the first result of a call, results delivered late, and whatever other tools return during the wait are all handled the same cautious way. Placement matters too: `system` prompts and plain user `text` blocks are the wrong home for this content. The container to keep it in is the `tool_result` block.